Amazon Bedrock and Azure-hosted Microsoft Foundry each list only one model for setting a thinking budget, and that decides which model works across all platforms. The same model is marked available on the Claude API, Amazon Bedrock (bedrock-runtime), Claude Platform on AWS, both Google Cloud offerings (Anthropic managed and Google managed) and Foundry hosted on Anthropic. It is Claude Haiku 4.5, and the Messages API feature is extended thinking, a legacy setting enabled by `thinking.type: "enabled"` with `budget_tokens`.